**Our edge logs keep response headers only, not bodies. Can I build a dropped-thinking alert from that?**

You would undercount. When the Claude API drops a `thinking` block under preserved thinking, a diagnosis header may accompany the response, but that header is best-effort and unpublished. A drop can happen with no header at all, and a pipeline that reads only headers misses every such case.

The contract is the `input_transformations` field in the response body, so build the alert on that, even if it means extending what you log. Send the `thinking-binding-controls-2026-08-01` beta so the field is present. Without that beta the response has no `input_transformations`, and the resulting silence is no evidence of a clean history.